**Q: Hi! First time setting up Claude Desktop for my org. We have a gateway, and I'm lost on which settings say who serves the model and which models show up. Any pointers?**

Start with five MDM keys, the names used for plist or registry deployment. All five were part of the baseline managed configuration listed under Claude Desktop v1.3036.0 (2026-04-16). `inferenceProvider` is an enum that selects the inference provider. `inferenceModels` is the model list, an array whose entries can be strings or objects. `deploymentOrganizationUuid` is a string with your organization UUID. For the gateway itself, `inferenceGatewayBaseUrl` holds the base URL and `inferenceGatewayApiKey` holds the API key, both as strings.